An operations developer for an online furniture store wired Anthropic's audit events into the company's SIEM (security information and event management) tool. Her scheduled export looks back only 15 minutes, and she later discovers events in the feed that the export never collected.

The window is too short. Access Transparency delivers `anthropic_access` and `cmek_preserve` events to the Compliance API Activity Feed within 2 business days of the access or preservation they record. It is not a real-time alerting channel.

She should configure both SIEM alerting and scheduled exports with a lookback that matches those 2 business days. An event can also become visible up to 2 business days after its `created_at` time, so when polling by `created_at` window she needs consecutive windows to overlap by at least that much. The `accessed_at` field tells her when the view itself happened.